**`otlpTracesEnabled` versus Claude Code's tracing settings**

`otlpTracesEnabled` is the sole control over trace export (beta) in Claude Desktop on third-party (3P) when `otlpEndpoint`, the OpenTelemetry collector address, is set. It alone decides whether chats, tasks, and Code sessions export traces. Leaving it unset or `false` keeps traces off even if Claude Code's own settings on the device turn tracing on, and that holds for Claude Code's managed settings too. This behavior applies to Claude Desktop 1.52386.0 or later.

```json
{
  "otlpEndpoint": "https://otel-collector.example.com:4318",
  "otlpTracesEnabled": false
}
```